An old Amazon S3 bucket can't be dropped right after a workspace switches away from it or quits customer-owned storage in the Enterprise Frontier Safeguards (EFS) beta. Both the bucket and Anthropic's access must remain until two things are true: all of its contents have outlived the retention period, and it has disappeared from the Claude Console list called **Storage destinations**. Even then the bucket won't be empty, since certain objects remain.